A mining company's org-chart viewer already loads people from the Admin API's List members call. Now a hover card should show each geologist's Claude courses, and the developer is about to build a lookup table by hand to connect the two data sets.

No such table is needed. In a Claude Academy enrollment, `actor.user_id` is the member's user ID, the same one that List members returns, so it works as the join key.

Check the actor type first. Both `actor.user_id` and `actor.email_address` are present only when `actor.type` is `user_actor`, and Anthropic can add other types. In Python:

```python
actor = enrollment["actor"]
if actor["type"] == "user_actor":
    courses_by_user.setdefault(actor["user_id"], []).append(enrollment)
```

With that guard, an actor of a future type is skipped instead of breaking the viewer.